**"Bounded jobs only" (Binder Gauntlet cluster rule 3)**

"Bounded jobs only" is the third rule in Binder Gauntlet's cluster guide (anthropics/life-sciences), covering jobs that a Claude Code session submits for GPU steps. Every Kubernetes Job sets these two values:

```yaml
backoffLimit: 0
automountServiceAccountToken: false
```

It also has an `activeDeadlineSeconds`, CPU, memory and GPU limits, no secrets mounted and no network use. The Job's command tees its own output to `/work/logs/` on the work volume, so the log survives a deadline kill. Slurm scripts carry `--time` and write their log to the shared folder.